A team that wants strong production retrieval, prefers to avoid per-query costs, and is able to run and maintain Elasticsearch fits the "balanced" profile in the Claude Cookbook's contextual retrieval guide (September 13, 2024). For this profile the guide cites 93% Pass@10 on its codebase dataset, where Pass@10 checks whether the right chunk appears in the first 10 results. The matching approach is hybrid search using contextual BM25.